# Preflight checklist before an EFS workspace leaves its bucket

Work through this list before you move any workspace off a Google Cloud bucket that serves as customer-owned storage for Enterprise Frontier Safeguards (EFS, in beta). Customer-owned storage holds a workspace's Sealed Safety Data in your own cloud account.

- **Open Safety Cases are closed.** Your team answers a Safety Case by creating a file such as `<organization ID>/review-responses/<case_id>.json` in the bucket. Respond to each open case and wait for it to close. Change or remove the bucket sooner, and Anthropic might never read your response file.
- **Organization policy permits the move.** With the Admin API, a detach can come back with `workspace_policy_violation` when the policy requires customer-owned storage or requires Anthropic Human Review to be off. In the Claude Console, if the **Anthropic managed** card can't be selected, change the organization's policy for new workspaces first.
- **The team accepts leaving EFS.** On the workspace's **Data retention** page, both the **Anthropic managed** card and the **Legacy ZDR** (Zero Data Retention) card take the workspace off EFS. The **Anthropic managed** card can also switch Anthropic Human Review back on.
- **The Terraform setup file still sits with its state.** If the file goes missing, Terraform plans to destroy everything left in the state, and `prevent_destroy` stops protecting it.
- **No cancellation or project deletion is scheduled first.** On Claude Models on Google Cloud (Anthropic managed), neither canceling the subscription nor deleting the project moves a workspace off the bucket, so both wait until you have finished every step of leaving it.